Owen supports sixty laptops at an engineering consultancy. A non-Google vendor insists on an app secret before staff can log in from Claude Desktop, and the admin page won't store it. He is tempted to email the secret around.

The feature for this is the **Client secret helper script** field of the Claude Desktop managed MCP server. In the Enterprise Admin Console, **Client secret** stores only the secret of a Google **Desktop app** client; for everything else the secret stays on the device. Owen installs a script that prints the secret on every device, in a folder that only administrators can change, and enters the script's full path in **Client secret helper script**. He also fills in **Authorization server**, which is then required. The console stores only the path, so he distributes the script itself through device management.